**Jurisdictional scope of `aia-generation`**

The `aia-generation` skill in Anthropic's ai-governance-legal plugin applies the regulatory regimes listed under `## Regulatory footprint` in the team's practice profile, a `CLAUDE.md` file. It warns that AI legal rules, risk classifications and deployment obligations vary materially by jurisdiction and are moving fast. If the system is or will be deployed outside that footprint, or a choice-of-law question is in play, the analysis may not apply as written, and the skill says to re-run it or expand the footprint.